**Is it right that the Leadfeeder plugin for Claude has six skills?**

Yes, there are six, and together they cover the work from first signal to saved account. Each has a display name and an identifier:

- Getting Started (`a-getting-started`) runs a 30-second readiness check.
- Daily Visitor Brief (`daily-visitor-brief`) surfaces the high-intent accounts on your site.
- Visitor Company Brief (`visitor-company-brief`) researches a company that visited.
- Find My Buyer (`find-my-buyer`) finds the right contacts at that company.
- Outreach Companion (`outreach-companion`) helps you personalise your outreach.
- Add to Pipeline (`add-to-pipeline`) adds companies to your Leadfeeder lists.

Note that the identifier for Getting Started carries an `a-` prefix, while the other five simply match their display names.